Two researchers share a workstation under separate user accounts. One has pointed Claude at the lab's gateway by typing the settings into the app. The other asks whether her account is affected, and the first wonders how to fix a mistyped endpoint and how to get back to the regular app.

With single-machine setup of Claude Desktop on third-party (3P), the configuration is saved in the application's local config file and holds only for that device and that user account. The second researcher's account doesn't get it, and neither does any other computer.

To correct the endpoint, the first researcher reopens **Developer → Configure Third-Party Inference…**, where the configuration can be edited at any time. To use standard Claude Desktop again, he picks the Anthropic sign-in option on the sign-in screen.